**Q: Where does gap-surfacer look up owners and escalation, and will it keep nagging me about setup?**

The gap-surfacer skill of the regulatory-legal plugin, in Anthropic's claude-for-legal repository, reads gap-response owners and the escalation path from this file:

`~/.claude/plugins/config/claude-for-legal/regulatory-legal/CLAUDE.md`

It tells Claude to bring up configuration only when a value it needs is empty or still reads `[PLACEHOLDER]`. In that case Claude appends a note to the output about what is missing and how to fill it in. Once the values are filled in, the notes stop. The skill's instruction on this point is one sentence: "Say nothing about config when the values are populated."